**We already have a GitHub Actions federation issuer**

*Someone in our Anthropic organization set up a GitHub Actions issuer for Workload Identity Federation a while ago. Should my new Terraform configuration just make its own?*

Don't create another. Import the existing issuer into Terraform as an `anthropic_federation_issuer`, and set `name` to the name it already has. With the Anthropic Terraform provider on the Claude API, an issuer already named `github-actions` has this block:

```hcl
resource "anthropic_federation_issuer" "github" {
  name       = "github-actions"
  issuer_url = "https://token.actions.githubusercontent.com"
}
```

Check which federation rules depend on the issuer. If it backs a rule with the `org:admin` scope, make any later change to the issuer in the Claude Console.